**Deciding whether to watch "AI agents in the Enterprise"**

The webinar "AI agents in the Enterprise: Leadership lessons and demos from Box and Anthropic" can be watched on demand on claude.com. Anthropic and Box presented it as a technical deep dive that paired leadership lessons on building and scaling sophisticated AI agents with hands-on demos. Its announced topics indicate which questions it was meant to address.

*If the question is about context and business value:* the listed topics began with how AI agents have evolved and what business impact they have.

*If the question is about implementation:* the agenda promised real-world implementation strategies together with lessons learned.

*If the question is what a company does with Claude in practice:* Box served as the example. The session covered how Box was using Claude to power enterprise AI agents across several use cases. Two were named, metadata extraction and search, and the description added "and more" without listing the others.

*If the question is about rolling agents out in a large organization:* best practices for enterprise deployment closed the list of topics.

Viewers weighing whose perspective they would hear can look at the featured speakers. Ben Kus appeared as Box's CTO, while Anthropic was represented by Michael Gerstenhaber, Head of Product Management, and Barry Zhang, Member of Technical Staff.